Dmitri, a site reliability engineer, routes his company's Claude Code traffic through a custom proxy named in `ANTHROPIC_BASE_URL`. The proxy's logs and Claude Code's traces don't link up, and he has been matching them by timestamp.

Setting `CLAUDE_CODE_PROPAGATE_TRACEPARENT` to `1` makes Claude Code propagate W3C trace context when `ANTHROPIC_BASE_URL` points at a custom proxy:

```bash
export CLAUDE_CODE_PROPAGATE_TRACEPARENT="1"
claude
```

It works while tracing is active, and traces are a beta feature of Claude Code. Under those conditions, Claude Code adds the `traceparent` header to model requests from the conversation and from subagents. The header also goes on MCP (Model Context Protocol) requests that use `http` or `sse`. In addition, Claude Code sets the `TRACEPARENT` environment variable for some local commands, such as Bash, PowerShell, and hook commands.